A valid token does not guarantee that a Zoom meeting's assets can be fetched. The token may lack the `meeting:read:assets` scope, the caller may have guessed a `meetingId` rather than supplying the correct UUID or numeric ID, or the user may simply have no access to the assets of that meeting. The Zoom plugin for Claude gives these three as the most frequent explanations when meeting assets retrieval fails on the Zoom MCP server.